Fatima is a solo developer building a research assistant made of several cooperating agents. She asks Claude Code for help scaffolding the team and notices that the result no longer uses `coordinator`, which her earlier project did.

The difference comes from Claude Code 2.1.309. That release changed the `/claude-api` skill to build Managed Agents subagent teams on `multiagent_20261001` instead of `coordinator`. Dynamic workflows are on by default in what the skill builds.

When Fatima uses `/claude-api` on 2.1.309 to create a Managed Agents subagent team, she should expect two things: the team is built on `multiagent_20261001`, and dynamic workflows start out turned on. The absence of `coordinator` from the new scaffold is the intended result of this change to the skill.